On her first day with Claude, a graduate student in microbiology named Amara is about to paste in her draft manuscript and her raw plate counts, simply to see what happens. AI Fluency for Scientists (beta), the Claude Academy course for life scientists, advises two steps before any work is handed to an AI. First, make a plan for how you will collaborate with it. Second, decide which data you feel comfortable sharing with it. The part of the course called "Lay the groundwork" covers this, and Amara would finish it with an understanding of different ways to collaborate with AI and a set of rules for what she wants to share.